On an Apple silicon Mac, two Docker Desktop settings matter for running policy-governed agent sandboxes: host networking has to be on, and Enhanced Container Isolation has to be off. A Linux machine has different conditions, namely version 6.2 or later and the Landlock kernel feature enabled. The README of the claude-quickstarts OpenShell demo for Claude Managed Agents gives these as the platforms on which NVIDIA OpenShell runs.